A recurring finance draft from Claude might be held up waiting for your answer, or might finish having skipped one of your connected tools. Both can happen when a connector tool needs your approval in the middle of a scheduled task run. Connectors are what link Claude to systems like a ledger or SharePoint. Since a run can end without a tool it was meant to use, check each draft against its export before sharing.